**Directory groups** in Claude for Government are the groups that an agency's identity provider has pushed over SCIM, the standard provisioning protocol. After the push, they appear on the tenant's Identity and access page with their member counts. A tenant administrator can order the list, and that order sets the priority for group-level configuration on the Config page and for seat-tier mappings. Reordering can have an effect before the next directory sync: members who belong to more than one group mapped to a seat tier in their organization may end up on a different tier.